**Confirming that Claude Code will call your mod's hook**

If a handler in your Claude Code mod never seems to fire, check whether Claude Code found it at all (mods call for v2.1.287 or later). Run `claude plugin validate` on the mod's directory and look for the event. A handler filtered to the `/tally` command appears as `command.run{command=tally}`, its filter in braces, on the `hooks:` line, and a hook whose event isn't listed there is never called. To see which mods API methods were detected, such as `$.command.register, $.ui.invalidate`, read the `calls:` line.